"How much can I rely on an answer if Claude has never seen my files?" That question came from Priya, who manages grants for a community theater and often asks Claude about her own projects.

Anthropic and its partner Andela planned to address it in their live webinar "Connectors: put Claude to work in the tools you use every day," scheduled for December 18, 2026. Connectors link Claude to a person's email, calendar, files and chat. One part of the session was set to show why context matters, and the method was a direct comparison: the same request would be answered twice, once with access to the user's work and once without it. The session was also set to explain why the difference between those two answers changes what the user can trust.